Web search and fetch, together with MCP servers, are the Claude Managed Agents (beta) tools that take an agent beyond its sandbox. The first pair searches the web and retrieves content from URLs, and you can optionally restrict it to an allowlist or a blocklist of domains. MCP servers connect Claude to external tool providers. They are part of an agent's definition, alongside the model, system prompt, tools and skills.